Anthropic's guide "The AI Investment Firm" contrasts paper replication in quantitative research before and after Claude Code. Researchers used to put off replicating a paper until they had bandwidth to take it on. With Claude Code, the guide says, they receive a first pass on the same day that they hand over the paper.